"Lines of code accepted" and "suggestion accept rate" are two insights in Activity Metrics, the productivity tracking built into Claude Code. The first tracks the actual code volume that developers are accepting and using from Claude Code. The second helps a team understand how well Claude Code's suggestions align with its needs. Anthropic describes both in its guide "Scaling agentic coding across your organization".